One paragraph of a wedding speech shows up twice in a speechwriting app, always right after the server has rejoined an agent run. Nothing was written twice. The same event was simply read from two places.

After a mid-session reconnect to a Claude Managed Agents session, an event can appear both in the listed history and on the live stream. The Java client dedupes by event `id`, filling a set from the history before it tails anything. With the stream already opened through `streamStreaming(session.id())`:

```java
var seenEventIds = new HashSet<String>();
for (var past : client.beta().sessions().events().list(session.id()).autoPager()) {
    Optional<Map<String, JsonValue>> obj = past._json().orElseThrow().asObject();
    seenEventIds.add(obj.orElseThrow().get("id").asStringOrThrow());
}
```

The live loop starts once this set is full, and it skips every event whose id is in `seenEventIds`.